**What do I actually get when I add Tiniest Cloud to Claude?**

The Tiniest Cloud plugin in the Claude marketplace has three components. The first is the Tiniest Cloud connector, which connects to `app.tiniest.cloud`. The other two are named `tiny` and `tiny-design`. In the plugin's descriptions, `tiny` is for building apps, websites, dashboards and reports and deploying them to Tiniest Cloud, while `tiny-design` covers how things built for Tiniest Cloud should look and feel. All three appear under the "What's included" heading of the plugin's page on claude.com.